**Briefing: tools behind the docx skill and its comment helper**

*Subject.* The docx skill in Anthropic's anthropics/skills GitHub repository instructs Claude on creating, reading and editing Word documents (`.docx`) and templates (`.dotx`). This briefing covers its external dependencies and its script for adding comments straight to a file.

*Dependencies.* The skill lists four:

- `docx`, the npm package. It comes preinstalled, and Claude is to install it only when `require('docx')` fails.
- `pandoc`, which the skill uses to read content with `pandoc -t markdown file.docx`.
- LibreOffice, invoked as `soffice`.
- `pdftoppm`, from Poppler.

*Commenting on a file directly.* The skill's `scripts/comment.py` does not need an unpacked directory; it can be run on a `.docx` as it stands. The command takes the input document, the text of the comment, and an output name after `-o`:

```bash
python scripts/comment.py contract.docx "This cap is too low" -o annotated.docx
```

In this example the input is `contract.docx` and the result is saved as `annotated.docx`.

*What the script produces.* It writes `comments.xml`, `commentsExtended.xml`, `commentsIds.xml` and `commentsExtensible.xml`, together with the relationships and the content-type overrides. Comment IDs are auto-assigned by the script.

*Condition to remember.* A newly written comment stays invisible until its markers are in `word/document.xml`. The script prints those markers, a `<w:commentRangeStart>`/`<w:commentRangeEnd>`/`<w:commentReference>` snippet, after it has written the comment files.